**Checking whether a Claude Code plugin is installed and switched on**

Priya, a front-end developer, added a formatting plugin to Claude Code last week. Today she asked Claude to use it and nothing happened. Her instinct was to uninstall and start over, but Claude Code can show the plugin's state first, and that check should come before changing anything.

Inside a running Claude Code session, she types `/plugin` and opens the **Installed** tab. The plugin should be listed there and marked as enabled.

The same list is available from the shell without starting a session:

```shell
claude plugin list
```

This command prints each plugin's version, its scope, and a status line. An active plugin shows `Status: ✔ enabled`. Either view answers the first two questions about a silent plugin: whether it is installed, and whether it is turned on.